**Default filter in oc-status**

The oc-status skill in Anthropic's litigation-legal plugin (anthropics/claude-for-legal) decides which matters get a status email to outside counsel by applying a default filter to the matter log. A matter must meet all three conditions:

- `status != closed`
- `outside_counsel.firm != null` AND `outside_counsel.lead != null`
- either its last update is more than 10 days old, or it has a `next_deadline` within 21 days

The 10-day threshold is explained as allowing time for something to have happened on the matter.